For a weekly summary at a consulting firm, operations analyst Dana wants a script that lists Zoom meetings, opens the details of each, shows who attended and reports on sharing and recording. She has to request the right permissions for four calls.

The Zoom plugin, a partner-built plugin in Anthropic's knowledge-work-plugins repository, includes a granular scopes reference that pairs endpoints with OAuth permission strings. It gives these for the dashboard meeting endpoints:

- List meetings: `dashboard:read:list_meetings`
- Get meeting details: `dashboard:read:meeting`
- List meeting participants: `dashboard:read:list_meeting_participants`
- Get meeting sharing/recording details: `dashboard:read:meeting_sharing`

Every one of them is listed with an `:admin` or a `:master` suffix, so the full string Dana requests looks like `dashboard:read:meeting_sharing:admin`. Because each endpoint has its own scope, her script needs all four to cover the four calls.